**Q: I'm new to Claude Code's mods and reading through the telemetry one. Why would an analytics plugin care about a session beginning or finishing?**

A mod is a Claude Code plugin whose behaviour lives in hooks on the engine's events, and the `telemetry` mod hooks two session events for different purposes. On `session.start`, it learns whether a person is at the prompt. On `session.end`, it sends the analytics rows that are still waiting. The second hook fits how the mod delivers rows: they are queued and go out in batches, a few seconds after the first row was queued, at once when a hundred are waiting, and when the session ends. The `session.end` hook covers that last case.